To learn whether a program from Anthropic reaches workspaces on its own or requires workspaces to be assigned, an organization Admin reads the program card in the Claude Console. The cards are found by signing in as an organization Admin and going to Organization settings > Programs. Grants appear only after Anthropic issues one, so the organization needs a grant beforehand.